At a logistics firm, the head of analytics runs teams that each keep their own numbers and serve one narrow purpose. He wants an example of a company that reorganized this kind of work and then built AI on top of it. Cox Automotive followed that path. Over the decade before Anthropic's case study, its data teams moved from siloed operations focused primarily on vehicle valuations to building a centralized, governed data platform that powers AI applications across all its solutions. The case study adds that Cox Automotive invests heavily in maintaining a high-quality data foundation. It also uses Claude in Amazon Bedrock on the platform itself, generating comprehensive descriptions of datasets from sparse metadata so that teams can better understand and use their data assets.